Task 5 of the initiating-coverage skill in anthropics/financial-services is Report Assembly, the last step in Anthropic's five-task workflow for equity research initiation reports. It requires all previous tasks (1-4): company research, financial modeling, valuation analysis and chart generation. The task compiles the final report, which runs 30-50 pages and is delivered as a .docx file with nothing else alongside it.